After a school district's connection to a lesson-planning app ends, the app's logs show a puzzling mix. Some calls with the district's access token fail with a 401, others with a 403, and the two alternate without a pattern. The developer had written code that expected one error first and the other later.

The app uses linked billing, in beta on the Claude API, where a connection is the record tying a customer's Claude organization to one of the app's user profiles. Once that connection ends, any request with its token can receive either 401 `authentication_error` or 403 `user_profile_billing_not_authorized`. No order is fixed.

The code should therefore expect either error on any such request. For the 401, linking the district again applies when its profile shows as **Unlinked**, the app holds no refresh token, or a refresh returns `invalid_grant`.